A coffee roaster's internal portal needs two widgets: the five most recently added plugins, and the full release history of the roast-profile plugin. The developer plans to download everything and sort it in the browser.

Sorting is unnecessary, because every list in the Plugins API for Claude Enterprise organizations is ordered newest first. The `limit` parameter sets the rows per page. It defaults to 20 and has a minimum of 1, and its maximum depends on the list:

| List | Maximum `limit` |
| --- | --- |
| Plugins, installation settings, shares | 100 |
| Plugin versions, marketplaces | 1,000 |

```http
GET /v1/organizations/plugins?limit=5
GET /v1/organizations/plugins/{plugin_id}/versions?limit=1000
```

The first call suits the recent-plugins widget, although List plugins can return fewer rows than `limit` while `next_page` is still set. In that case the portal passes `next_page` as `page` until it has five.